**Following a Claude Tag credential through approval**

In claude.ai, a person can use a setup link to submit a Claude Tag credential for approval, and the Activity Feed records each step if the Compliance API is on. Submission appears as `ccr_agent_proxy_provisioning_link_submitted`. Approval is logged under the word "enabled", as `ccr_agent_proxy_provisioning_link_enabled`. Rejection has `credential` in place of `link` in its name: `ccr_agent_proxy_provisioning_credential_rejected`. Claude Tag also has an API, currently a beta limited to Claude Enterprise organizations.